`my-google-data` would break the naming rules for a Google Cloud bucket in Enterprise Frontier Safeguards (beta) customer-owned storage because it contains `google`, and `goog-data` would break them by starting with `goog`. A valid name is new, as Terraform builds the bucket, runs 3 to 63 characters of lowercase letters, digits and hyphens, and has a letter or digit at each end. For location, pick a single region from the **Connect storage** list in the Claude Console, like `us-east5`, never a dual-region or multi-region. In the Admin API registration, these two values go in the `provider_config` fields `bucket_name` and `region`.